The Claude Code ROI report generation prompt in the claude-code-monitoring-guide repository closes with two instructions about how the productivity report should be presented: "Use Mermaid diagrams for visualizations. Reference specific Linear ticket IDs where relevant." The first fixes the format of the report's visuals, such as those requested for the cost analysis. The second has Claude cite individual Linear tickets by ID, on the condition that they are relevant.